One shared token sits on the server that handles all of a data team's remote Claude Code work, and every task uses it. Lena, the data engineer who maintains that server, would like each task to get a credential of its own instead.

Her server is part of a Claude Code self-hosted environment, where cloud sessions run on infrastructure the organization operates. A session is one Claude Code task that a developer started, and a runner is the program on her host that claims the session and starts a Claude Code process for it. In this setup, wrapper scripts are a way to supply per-session credentials, so a wrapper script is the customization Lena should use. It is one of several options, alongside lifecycle hooks, on-demand runners, MCP servers, and permissions.

Self-hosted environments are in public beta on Team and Enterprise plans, and they are off by default.